**`autoModeEnabled` and new scheduled tasks**

`autoModeEnabled` is a configuration key in Claude Desktop on third-party (3P). In version 19.56994.0 or later, it decides the permission mode in which a new scheduled task in the Claude tab starts. A scheduled task is a prompt saved with a schedule. With the key set to `true`, the task starts in **Auto**, whether Claude creates it or the user creates it on the **Scheduled** page. One exception applies: a task that Claude creates in a project chat's thread starts in **Manual**. With the key set to `false` or left unset, the task starts in **Manual**.